The Anthropic organization used by Claude Models on Google Cloud (Anthropic managed) is a new one, created during setup and kept separate from every organization the company already has. It inherits neither the workspaces nor the Claude Console settings of an earlier organization. Stored resources don't move either: files, skills, batches and Managed Agents resources remain in the old organization where they were made. The platform is the Anthropic-operated Claude API reached with Google credentials and billed through Google Cloud Marketplace.